For a review that you launch yourself from Claude Code but that executes in a cloud sandbox, the option is Ultrareview. A claude.ai account sign-in is required. The trigger is what sets it apart from Code Review, the Team and Enterprise feature that starts from GitHub pull request activity or an `@claude review` comment: with Ultrareview, you start the review.